**Note to a new teammate: when we write our own tool loop in Go**

Hi Amara,

You asked why our Go services contain so few `for` loops around Claude API calls. We start from the Go SDK's tool runner (`BetaToolRunner`, currently in beta), which sends requests, runs tools and feeds results back on its own. It is the recommended default.

For new code, three requirements point to a manual loop: a human must sign off on a tool call before it executes, we need custom logging, or a tool should run only when some condition holds. Without one of those, use the runner.

Your ticket is a different case, because the ordering service already runs on the runner and now needs approval before it places an order. You don't have to rewrite it. Put the approval gate inside the handler of that tool, which is the function that the runner calls to execute it. To inspect or validate what Claude sends along the way, step through the run with `NextMessage()` or `All()` and read each message. If a message calls for a change, the runner's `Params` field is public, and editing it adjusts the next request.

One case has no runner-based option. Async tools aren't supported by the runner, so they always mean a manual loop. Build it from the async-tools pattern, and don't copy the standard manual loop for them.

Dmitri